**Lab exercise: CSV in, text file out, with Claude Managed Agents and Ruby**

In this exercise a Ruby script hands a CSV to an existing agent, checks what happened, and saves a file from the session. It assumes that `client`, `agent` and `environment` already exist. Agents are persistent, so the agent is created once during setup and reused by ID. The calls sit under `client.beta`.

*Step 1. Upload the data.* The upload takes a `Pathname`, so the library has to be required first.

```ruby
require "pathname"
file = client.beta.files.upload(file: Pathname("data.csv"))
```

*Step 2. Start a session with the file mounted.* A session is one run of the agent. Its `resources` array names the uploaded file by `file.id` and sets the path where it appears.

```ruby
session = client.beta.sessions.create(
  agent: agent.id,
  environment_id: environment.id,
  async_tools: {type: "enabled"},
  resources: [{type: "file", file_id: file.id, mount_path: "/data.csv"}]
)
```

*Step 3. Send your request, then poll.* User messages go through `client.beta.sessions.events.send_`, with the trailing underscore. Polling is the alternative to holding a stream open, and `auto_paging_each` walks through every page of events.

```ruby
client.beta.sessions.events.list(session.id).auto_paging_each do |event|
  puts "#{event.type}: #{event.id}"
end
```

*Step 4. Save a session file.* Give the session ID as `scope_id` and include the `managed-agents-2026-04-01` beta. Download by file ID, then write the result of `content.read` to disk with `File.binwrite`.

```ruby
files = client.beta.files.list(scope_id: session.id, betas: ["managed-agents-2026-04-01"])
content = client.beta.files.download(files.data[0].id)
File.binwrite("output.txt", content.read)
```

The index `0` selects the first entry in `files.data`; change it to fetch another listed file.